# Self-check after auditing the Tamberwick Home support desk

`examples/support-desk/ANSWER-KEY.md` in the anthropics/single-agent-loop-kit repository lists the verdict planted for each subagent of a made-up support system, a router plus six subagents for Tamberwick Home. It should be read only once the audit is done, as a test of whether the audit reached the intended findings. Besides the verdicts, it lists other things an audit should notice. These questions cover several of them.

*Did the audit spot the conflicting router rules?* The key's word for the router prompt is "Frankenprompt". One team says call orders before shipping, another says send delivery questions to shipping first, and the returns team's rule claims mixed requests even when they also need something else.

*Did it find repeated tool wrappers?* Three teams wrap `get_order` in `app/tools.py`.

*Did it notice unchecked ids?* The starting tools trust any customer or order id the model supplies, which lets `account` read and change any account named in the chat. The key says this hard limit belongs in the harness. `single_loop/` fixes it by taking the customer from the session, exposing no customer id to any tool, and checking every order, tracking id and serial number against that customer (`single_loop/customer.py`).

*Did it choose the right eval?* `evals/golden.jsonl` grades end-to-end task completion and should be the main metric. `evals/routing_accuracy.jsonl` only grades the first subagent picked, a measure that loses its meaning once subagents fold.

*Did it question the `diagnostics` verdict?* If `fetch_device_logs` returned just the ERR lines, the big log read would vanish and `fold` would replace `as-tool`. The key credits an audit that raises this as an open question, while the example keeps `as-tool` to cover that path.